**An annotated plan template for a latency search on a Claude API workload**

Before any comparison runs, the measured search (a staged comparison of many latency changes, called levers, on an eval) needs an agreed plan. It fits in about a screenful and has the fields below.

```text
Levers in:
Levers out (one line each, reason beside it):
Order of work and time needed:
Price (range):
Budget for measuring (dollars, time):
Cost limit per task:
What exists at the end:
```

**Levers in.** List every lever that suits the workload's shape, anything the person requesting the work named, and any lever newer than the guidance being followed.

**Levers out.** Each exclusion carries its reason. Write "not available" only after checking the lever's current documentation page; a cached availability table is not sufficient evidence by itself. The eval can overturn a wrong inclusion by measuring it, but it never gets to correct a skip.

**Price.** Give a range, alongside what will run, in which order and for how long.

**Budget and cost limit.** These take two lines because they are two decisions. The budget caps what the measuring consumes and may cover the whole plan or a smaller one with its omissions listed. The cost limit applies to each task and is required because paid levers are under consideration. Filling in the budget line leaves the limit line still open.

**Larger models and higher effort.** Both count as paid levers, yet neither can be priced per task in advance, since that cost is known only after a run. Keep them in the sweep of model, effort and thinking, where they receive the quick first pass and are judged on the cost it measures.